# Code review: a release checklist for Claude Managed Agents self-hosted sandboxes

A teammate proposed this checklist for upgrading the self-hosted Claude Managed Agents sandboxes on Kubernetes to a new `sandboxes-vX.Y.Z` release:

```
1. Allow the release's version tag in the cluster's image admission policy.
2. Start cma-sandbox-source and browse the package code inside it.
3. Look up each Alpine package's license on the web.
```

**Step 1: change requested.** A registry tag can be moved, so allowing a tag doesn't guarantee which image runs. A digest is fixed. Take the dispatcher and sandbox digests from the release notes or from `sandboxes_X.Y.Z_checksums.txt`, put them in the Helm chart's `image.dispatcherDigest` and `image.sandboxDigest`, and have the admission policy allow exactly those two digests.

**Step 2: change requested.** `cma-sandbox-source` contains files only. It is published under the same tag as the `cma-sandbox` image and carries Alpine's build recipes, patches and upstream archives for that image's GPL and LGPL packages. Copy the files out to read them:

```sh
docker create --name cma-sandbox-source us-docker.pkg.dev/anthropic-public-registry/sandboxes/cma-sandbox-source:<version> -
docker cp cma-sandbox-source:/src . && docker rm cma-sandbox-source
```

**Step 3: unnecessary.** The images carry their own license information. In `cma-sandbox`, every Alpine package and its license appear in `/usr/share/doc/cma-sandbox/THIRD_PARTY_NOTICES`, the license texts are in the neighboring `licenses/` folder, and `ant/` covers `ant`, Go and the modules compiled into it. The `cma-dispatcher` image keeps the `sandboxes/` directory's license in `/usr/share/doc/cma-dispatcher`, with the licenses of its compiled-in Go modules under `third_party/`.